The lead engineer on a homework-tutoring product has to brief his team on the model behind it, Claude Sonnet 5. A colleague asks how Anthropic tested the model for safety and what it decided about releasing it. His draft answer is stitched together from blog posts and forum comments.

Anthropic's own account is the Claude Sonnet 5 system card, a document that records the safety evaluations and deployment decisions for that model. It lives on Anthropic's main site at https://www.anthropic.com/claude-sonnet-5-system-card. Those two subjects match the colleague's two questions, so the engineer can read the card and cite it in place of secondhand summaries. This card is about Claude Sonnet 5, a legacy model released June 30, 2026; the current Sonnet model is Claude Sonnet 5.6.